A developer hoping to flip one flag so that Claude delegates to parallel subagents all session long will not find that flag among the Claude API's parameters. The result comes from existing features used together. Requests run at a documented effort value, a system message inserted mid-conversation announces that the behavior is on (where the model and platform support that), and the description of the orchestration tool supplies ongoing consent to run workflows. Anthropic's name for the combination is an orchestration mode.